**Installation settings and shares after a Plugin is deleted**

A member of a Claude Enterprise organization loses their own Plugin, and its shares are withdrawn, when that member-owned Plugin is deleted through the Plugins API. For a Plugin that the organization owns, the accompanying loss is different: its installation settings disappear at the same time as the Plugin. Both outcomes come from one permanent operation, a `DELETE` request to `/v1/organizations/plugins/{plugin_id}`, which is the Delete Plugin endpoint.